**Q: When a run is stopping, can my hook see what Claude said last and whether anything is still pending? I'm building with the Python Agent SDK.**

`StopHookInput`, the input for the `Stop` hook event in `claude-agent-sdk`, has three optional fields for this. `last_assistant_message` is a `str` with the text of Claude's last message. `background_tasks` is a `list[BackgroundTaskSummary]` describing in-flight background work in this session. `session_crons` is a `list[SessionCronSummary]` covering session-scoped scheduled tasks.

Each is marked `NotRequired`, so any of them may be absent from the input and should be read with a default:

```python
def stop_report(hook_input):
    last = hook_input.get("last_assistant_message")
    tasks = hook_input.get("background_tasks", [])
    crons = hook_input.get("session_crons", [])
    return last, len(tasks), len(crons)
```